Line cooks tap a tablet to ask for ingredient swaps in the middle of dinner service, and they walk away when the answer is slow. The developer of the kitchen app has tried a faster server with little change.

Four choices on Claude Platform affect how quickly a response arrives, and Anthropic's "Reduce latency" guide covers them:

1. **Model.** Claude Haiku 5.5 (`claude-haiku-5-5`) is rated Fastest in the current lineup and is built for latency-sensitive work.
2. **Effort level.** The `effort` parameter steers how deeply the model thinks. Claude Haiku 5.5 defaults to `medium` on the Claude API.
3. **Prompt shape.** Prompt length and output length both affect actual latency, so a short prompt asking for a one-line swap helps.
4. **Streaming.** Streamed output lets the cook begin reading before the reply is complete.

The Fastest rating is comparative, not a fixed response time.